Fatima reviews automation scripts for her infrastructure team. One script installs a Claude Code plugin whose marketplace entry runs a command, and she wants the script to identify the command she reviewed instead of passing a general yes.

`claude plugin install` has `--accept-command <sha256>` for this, in Claude Code v2.1.271 or later. It takes two runs. A first run with `--json` reports the displayed install command's `sha256` in `shownCommand`. A later run passes that value to accept the command in place of `-y`:

```bash
claude plugin install formatter@my-marketplace --json
claude plugin install formatter@my-marketplace --accept-command <sha256>
```

Fatima replaces `<sha256>` with the reported value. She also removes `-y` from the script, because `--accept-command` can't be combined with `-y`.